On the way back from lunch, a marketing director stops the general counsel and asks whether his team can have AI draft its newsletters. She would rather not decide company positions while walking to her desk.

That moment is the stated reason for the use-case-triage skill in the ai-governance-legal plugin of Anthropic's claude-for-legal repository. Its purpose is to stop the hallway conversation that begins "can we just use AI for this?" by giving a fast, calibrated answer from the registry, the company's record of AI use cases kept in its practice profile.

She describes the proposal after `/ai-governance-legal:use-case-triage` and gets a draft classification to review. If the answer is conditional, the skill aims to make the conditions concrete and the next step obvious, so the director learns what has to happen before he proceeds.